Follow-up emails to leads are supposed to sound like the business owner, so Claude is directed to work from a shared voice profile and write one draft for each lead the owner selects. With no profile on file, the next move is to request three emails the owner was happy with. A refusal leads to plain, neutral drafts that are labeled un-voiced, and inventing a personality is forbidden. Drafts are shown and not sent, and without Mail access the subject and body go into chat for the owner to paste. Anthropic's small-business plugin sets these rules in its lead-triage skill.